**Each phase in our Modernization Brief has a Scale like M or XL. That's a time estimate, right?**

It isn't. The code-modernization plugin's modernize-brief command writes every phase in this exact shape, which the build commands and the progress pane read:

```
#### Phase N — <name>
Command: /code-modernization:modernize-transform | -uplift | -reimagine      (exactly one)
Modules: <module ids exactly as in topology.json, comma separated>
Scale: S | M | L | XL
Risk: <level>; <top 2 risks and mitigations>
Entry criteria:
- [ ] <a condition that can be checked>
Exit criteria:
- [ ] <a condition that can be checked>
```

Scale is a T-shirt size anchored to the phase's share of the assessment's complexity index, and it ranks phases against each other. The brief states no person-months, weeks, dates or delivery estimate, on the command's reasoning that agentic work does not follow human-team productivity.